Client Snapshot is the first numbered part of the `/pre-meeting` template in Anthropic's Claude for Financial Advisors plugin. It is a five-row table. The rows give the household's names and ages; the client-since year and last review date; total assets under management (AUM) across the accounts; each account by masked number with its registration type, title and date opened; and the risk profile or investment policy statement (IPS) target. The template's example for the last row is "Moderate Growth — 70/30".